**How to apply `.env` fixes on the Compose stack**

Several faults in the development Docker Compose stack for self-hosted Claude Managed Agents are repaired by editing the `.env` file and bringing the stack up again from the terminal you use for Compose.

Start by confirming that your release matches these steps. An archive lacking a `compose` directory is an earlier release, and the current quickstart's commands won't fit it. Request the current one from your Anthropic account team.

1. **Database user.** If `docker compose up` halts with `required variable CMA_PG_USER is missing a value` and the install is new, add `CMA_PG_USER=cma_server` and run `docker compose up --build -d`. Do not add it while upgrading an existing stack. That case has its own upgrade fix for a missing `CMA_PG_USER`.

2. **Docker socket.** Workers run each session in a sandbox container. One that cannot reach the Docker daemon's socket exits, and its message names `CMA_DOCKER_SOCKET`. Set the variable to the path of your daemon's socket, then run `docker compose up -d`.

3. **Claude API key.** After correcting `ANTHROPIC_API_KEY` in `.env`, check your shell. When the shell sets the same variable, Compose picks the shell's value, so remove it first:

```bash
unset ANTHROPIC_API_KEY
docker compose up -d
```

A failed `database` check in a `not_ready` readiness answer calls for diagnosis before any edit. It indicates a rejected login, such as a wrong password, or a dropped connection. Run `docker compose logs -f cma-server` to learn which, and test whether the server can reach the database if neither shows.